**Before and after commit `3744400` in the long-horizon coding agent demo**

Anthropic's archived `riv2025-long-horizon-coding-agent-demo`, made for AWS re:Invent 2025, changed its agent's prompts in commit `3744400` to enforce a CDK-first deployment flow. CDK is the AWS tool that deploys infrastructure from code, and deploy-state is the deployment status kept in SSM (AWS Systems Manager). The comparison comes from the project's `CLAUDE.md`, which as of 2026-02-26 lists `us.anthropic.claude-opus-4-6-v1` as the model.

| Aspect | Before (issues #17, #22) | After |
|---|---|---|
| Phase structure | One "Phase 2: Infrastructure + Backend" | Phase 2a: CDK and stub handlers, commit and push. Phase 2b: poll deploy-state until succeeded, then full handlers |
| Checking deployment | Never polled; zero CloudWatch log entries for "deploy", "ssm", "apiUrl" | Polls SSM deploy-state |
| API address | `VITE_API_URL` never set, so the frontend defaulted to localStorage | Phase 3 reads the API URL from deploy-state and creates `frontend/.env` |

A third earlier problem lay in the pipeline: missing build steps made the deploy-infrastructure workflow fail 3 times. That was fixed separately, in commit `4a8867c`.

The messages in `claude_code.py` changed too. The initial message now says "WAIT for CI/CD deployment" and "Do NOT proceed until status=succeeded". The continuation message was simplified so that it checks deploy-state and wires `VITE_API_URL` if it is missing.

`CLAUDE.md` marks the change as verified on 2026-02-26. In a live run the agent committed CDK and stubs first, polled deploy-state, held the full handlers until deployment had succeeded, and put `VITE_API_URL` in a new `frontend/.env`.